**Questions and answers on ABC Legal's Claude adoption**

These answers draw on Anthropic's August 17, 2026 customer story about ABC Legal, a legal document delivery company based in the U.S.

**Were employees told to automate their work?**
No. After CTO Brandon Fuller brought Claude Enterprise to all 1,100 employees earlier in 2026, teams started unprompted, including service of process, eFiling, appearance counsel operations, marketing, compliance and finance. "They saw the ease of use of connectors and tools," Fuller recalled.

**Why does the company define its Claude Managed Agents as code?**
Fuller set this rule at first deployment. His reasoning is that "an agent is really just structured text, a prompt plus configuration, and anything that is text can live in a repository where the whole company can see it, review it, and improve it."

**Why did non-developers build agents?**
Sending every agent through the dev team would have created a bottleneck. To prove that non-developers could build production agents, Fuller had the 15-person steering committee, from finance, marketing, operations and development but with no software developers, clone the repository and use Claude Code. This was safe because they supplied only configuration and a prompt; the runtime came from Managed Agents.

**How do people see what agents are doing?**
Agents operate under human supervision and report actions or recommendations in Slack, where staff answer in threads and react with emoji. Hank, an internal code review agent, logs each review in a shared channel with the pull request's name and the resulting counts, leaving a public, searchable trail.

**What results were tracked?**
As of July 2026, Fuller's team counted 50+ Managed Agents in production and about 310 employees across every department using Claude for daily work. The cost of human tasks covered by some agents fell by up to ~50%, before heavy optimization.